**What gave someone the right to delete a knowledge document**

An actor who deletes a knowledge document from a Claude Security scan project may be the project's owner ("owner"), an individually added member ("member"), or an administrator of the organization's security scanning ("organization_admin"). Access can also come from the project being shared with the actor's organization ("organization_share") or from an all-projects capability like "Manage all projects", which covers every project in the workspace ("organization_capability"). The Claude Compliance API reports this in `access_via` on the `claude_security_knowledge_document_deleted` activity from `GET /v1/compliance/activities`, and omits it when the deletion involved no project relationship.